An administrator who wants to give a team command-based SSH connections in Claude Desktop cannot deliver them through server-managed settings, because Desktop ignores the key there. The entries have to sit on the computer itself, and Desktop takes managed ones from a single managed settings file or MDM policy. Individuals can put entries in their user settings instead. The key in question is `sshHostCommands`: it starts out unset, nothing but the desktop app reads it, and it needs a Claude account plus Desktop v3.6556.0 (macOS, Linux) or v4.16336.0 (Windows) or later.